A short visible answer from the Claude API can still come with a sizable charge when Claude reasoned at length before writing it. The response leaves out the text of that reasoning by default, yet every part of it is paid for. A cost estimate based only on the answer therefore misses the thinking, all of which is billed as output tokens, seen or unseen.